Live scores change constantly, so a football-commentary companion on Claude Mythos 5.1 keeps one scoreboard message in the transcript and overwrites it before every request. The scoreboard began at the end of the history, but by the following turn Claude's reply sits after it.

That overwrite is an edit to content already sent. With preserved thinking, the Claude API checks that every message before a `thinking` block matches the conversation that produced the block, and one edit to an earlier turn invalidates all thinking after it. Tail state re-rendered every turn is a tier 2 cause, fixable once.

The remedy is to append tail state as new turns and never rewrite it. When the score moves from 1-0 to 1-1, the app leaves the 1-0 message exactly as sent and adds the new score in a later turn.